A homework helper that Yuki is building receives everything from one-line vocabulary checks to multi-step physics problems. She began writing a classifier to guess which questions need extra reasoning before Claude answers.

The optional `thinking` parameter of the Claude Messages API (`POST /v1/messages`) configures Claude's thinking, and it has four types. With `"adaptive"`, Claude decides when and how much to think. With `"enabled"`, which is manual extended thinking, the developer sets a `budget_tokens` of at least 1,024. The other two types are `"disabled"` and `"between_tools"`. The adaptive type removes the need for Yuki's classifier:

```json
{"thinking": {"type": "adaptive"}}
```

Which `type` values are accepted depends on the model, and so does what happens when `thinking` is omitted. Yuki therefore confirms the behavior of the specific model she calls, and checks again whenever she changes models. Thinking tokens count toward `max_tokens`.